**Searching the menu for a zone option that isn't there**

An IT administrator, Hollis, is asked to make Claude Code display UTC times for a distributed engineering group. He scrolls through `/config` twice, finds **Time format**, and sees nothing for picking a region.

The setting exists, but `/config` has no row for it. Claude Code's `timeZone` key has to be written into a settings file. All four kinds accept it: user (`~/.claude/settings.json`), project (`.claude/settings.json`), local (`.claude/settings.local.json`), and the managed settings that an organization deploys. Hollis puts it in managed settings, using an IANA time zone name:

```json
{
  "timeZone": "UTC"
}
```

He also checks what the engineers have installed, since `timeZone` requires Claude Code v2.1.257 or later. Anyone whose `timeFormat` is `"24-hour-utc"` already sees UTC, and Claude Code ignores `timeZone` for that preset.